Copying the model name from a config file into eval results records what was requested, which may differ from what answered. For a Claude app tested with `/claude-api build-eval`, a fallback or capacity reroute would spoil the comparison unnoticed. Response fields do not always reveal it, so totals deserve a cross-check with provider usage or billing records when available. As the first defense, the runner raises a loud failure if the served model departs from the request by more than documented alias-to-snapshot resolution, and it fills each row's `model` field from the response.